**Finding the most recently created tunnel**

Diego administers the Anthropic organization of a game studio. Someone set up a tunnel this morning, and nobody remembers in which team's Workspace. His existing script fetches the MCP tunnels and then sorts them by date itself to find the latest one.

The sort is unnecessary. His script calls `GET /v1/organizations/tunnels`, the List Tunnels endpoint of the Admin API, which orders results by creation time, newest first. Results also span the caller's organization, so without a `workspace_id` filter Diego sees tunnels from every Workspace. The first entry of `data` on the first page is the newest tunnel returned; archived ones are left out unless `include_archived` is set.

This endpoint is deprecated and will be removed after a migration window. New integrations should use `/v1/tunnels` on the Claude API.